After sorting the eval failures of a Claude-powered regex explainer, a developer has a small leftover pile. The needed facts were present and reached, the grades look fair, the runs completed, and the cases fail the same way on every rerun. She is tempted to file them under the nearest label.

The `/claude-api hillclimb` workflow, which tunes an app against a fixed eval, uses five root-cause buckets when progress stalls: artifact gap, grader disagreement, harness/infra, structural and variance. A failure that fits none of them shouldn't be forced into one. The misfit is a signal in itself: the artifact being tuned, such as her prompt text, may not be the bottleneck for that slice of cases. The option to weigh is changing the target of the hill-climb. It is raised as an offer, and the person who set the goal decides whether to take it.